Calls to an MCP server continue after a restore of self-hosted Claude Managed Agents, even when the restore has taken away the credential meant for them. Sessions then reach that server with some other credential, or with no credential at all. The item that can vanish this way is the `wag` credential, the vault entry for workload authorization grants (beta), which let the server get an OAuth access token per agent.